`CLAUDE_RUNNER_FETCH_DEPTH` sets how much history a Claude Code self-hosted runner fetches, with a default of 50 commits. Lower it to shorten the clone when the runner clones and then exits after one session. To skip the fresh clone entirely, supply a pre-warmed checkout and confirm that the runner uses it. A `checkout` hook runs in place of the runner's own clone, so if you have one, examine what the hook does instead. Self-hosted environments are in public beta on Team and Enterprise plans.